Per-message `effort` on Claude Models on Google Cloud (Anthropic managed) is a beta that places the effort setting in a system message's `output_config`. Ten models support it there, grouped here by family:

- Haiku: Claude Haiku 5.5
- Sonnet: Claude Sonnet 5.5 and Claude Sonnet 5.6
- Opus: Claude Opus 5, Claude Opus 5.5 and Claude Opus 5.6
- Mythos: Claude Mythos 5.1 and Claude Mythos 5.2
- Fable: Claude Fable 5.1 and Claude Fable 5.2